**Q: `/status` shows a Telemetry row. Does that confirm my Claude Code data reached our collector?**

It doesn't. Claude Code 2.1.335, released December 3, 2026, changed the Telemetry row of `/status` to say what the session is set to send to your organization's collector, meaning the system that receives the telemetry. The reason given for the change was that it can't tell whether the data arrived.

Read the row as a statement of configuration. It answers "what is this session set to send?" and leaves "did the collector receive it?" open. When you're troubleshooting missing telemetry, a correct-looking Telemetry row in `/status` is not proof of delivery.